The Gmail connector needs an enabling step on Claude's Team and Enterprise plans. An Owner or Primary Owner enables the connector first, and only then can users have Claude download a file attached to one of their emails, such as a PDF or Office file, and read or work with it. Even so, opening attachments isn't available in every organization, or where reading email is blocked or set to need approval.